A retired history lecturer records talks about his town and finds the timeline tools of ordinary video editors slow going. He wonders whether he could cut a rambling sentence from a video the way he would delete it from an essay. Descript is built around that idea: it makes video editing work like editing a document, so the user changes the text and the video updates to match. For bigger jobs there is Underlord, Descript's AI agent, which is powered by Claude and automates complex edits that users would otherwise do manually. The lecturer therefore has two ways to work in Descript. He can edit the words himself and let the video follow, or he can hand a complex edit to Underlord.